**Can the Claude apps gateway's audit log show what each request cost? And when a filter trips, does the log keep the text that triggered it?**

For cost, look at the `spend.metered` audit event. It records a request's tokens and estimated cost, and it applies when you log spend by group using the `admin.billing_group_tag` setting. The figure is an estimate.

For filters, the event is `guardrail.trace`. It tells you which filter fired but leaves out the matched text, so you won't find the triggering content there. Both events are single-line JSON records that the Claude apps gateway writes to stderr.